`client.beta.files.list` without `scope_id` is an easy mistake when the goal is to find the output of a Claude Managed Agents session. The unfiltered call to the Files API returns all files uploaded to the account. It is not restricted to the files that one session wrote to `/mnt/session/outputs/`. Passing the filter, as in this TypeScript SDK call, limits the result to that session's files:

```ts
await client.beta.files.list({
  scope_id,
  betas: ["managed-agents-2026-04-01"],
});
```